**A new entry turned up in `log_keys`, yet the old key is still signing. Did a rotation go wrong?**

Not necessarily, because a rotation is only one way that keys change. Anthropic can also add a signing key beside the current one in the Access Transparency transparency log (beta, Compliance API), without replacing anything. `log_keys`, returned by `GET /v1/compliance/transparency_log/keys`, lists such a key after it starts signing, whereas a planned rotation lists the new key beforehand. The `ml_dsa_65` key `acf4766b` is an example: it signs alongside the ECDSA key `1dff5fe4` from 2027-02-05. Check any new key against Anthropic's published key fingerprints, since an unlisted key is not legitimate.